Rendering UI state on screen in the email-agent demo (anthropics/claude-agent-sdk-demos) is the job of a React component written in TypeScript and saved in `client/components/custom/`, for example as `MyComponent.tsx`. The component gets two props, `state` and `onAction`, and draws values such as `state.count` and `state.items`. The type that describes both props is `ComponentProps`, exported by `'./ComponentRegistry'` and parameterized with the state's interface.

```typescript
import React from 'react';
import type { ComponentProps } from './ComponentRegistry';

interface MyState {
  items: Array<{ id: string; name: string }>;
  count: number;
}

export const MyComponent: React.FC<ComponentProps<MyState>> = ({ state, onAction }) => {
  return <div>Count: {state.count}</div>;
};
```